Identical prompts gave a gardening-advice service noticeably different plant knowledge bases each time Claude generated one, with test scores further apart than any single wording change could plausibly move them. The developer's workaround was to run the test questions many more times against each knowledge base.

Extra repetitions won't help. They all read one build, so they can't see how builds differ. The `/claude-api hillclimb` workflow, which tunes a Claude app against a fixed eval, offers two remedies when build-to-build spread exceeds a plausible one-edit effect.

The first is to build K times for each variant, meaning several knowledge bases per prompt version, and compare build-pooled means: the average score across a variant's builds. The second is to move the lever closer to the score, so that less stochastic generation sits between what gets edited and what gets graded.